How long will the finished document be? A research editor planning his review schedule needs to know how much text and how many pages a first-time coverage report on a company will bring to his desk.

The answer is set in Task 5 (Report Assembly) of the initiating-coverage skill, part of the equity-research plugin in Anthropic's financial-services repository on GitHub. That workflow tells Claude to write every section of the initiation report in full, with 10,000-15,000 words as the minimum, and to reach a minimum of 30-50 pages at 60-80% page density. Density here concerns how well each page is filled: the workflow lists sparse pages as a pitfall and asks for both text and visuals on every page.

These figures are instructions to Claude, and they give the editor the floor against which to check a delivered report.